**Q: While reviewing our agent's saved notes I spotted a database password. Can I just edit the line out and move on?**

Editing isn't enough. Each change to a memory in a Claude Managed Agents memory store (public beta) is recorded as an immutable snapshot called a memory version, with a `memver_...` ID. Removing the line produces a new version, and the earlier ones still hold the password.

The cleanup has two steps:

1. Delete the memory that the secret was written to.
2. Redact the memory versions that contain it.

Act promptly, since memories are returned verbatim to every later session that mounts the store. For future sessions, supply the password through a vault `environment_variable` credential instead of memory.